**How to close out a Default Attack Surface Reduction run**

The ninth and last step of stage 1 in the attack-surface-analysis skill, part of Anthropic's Claude Security plugin for Claude Code, is "Write the handoff and give the report". These are the things it and the completion checklist ask Claude to do.

1. **Record the pin with the results.** The pin comes from the starting instructions, and every reachability claim is relative to it.

2. **Have the measurements ready.** Three are required. The first is the lines of code that the gates (patches that reduce reachability) would make unreachable, given both as an absolute number and as a percentage of core, with "core" defined. The second is the entry points the gates would close out of the total. The third is each candidate's axis movement, such as 0-click to 1-click.

3. **Write the files.** `findings/`, `inventory.md` and `handoff.md` follow the layout that SKILL.md gives, and they go on local disk only.

4. **Fill `handoff.md` for stage 2.** It needs the pin, the entry points, what the default configuration actually enables, one line per confirmed candidate with its axis movement, the gates, `regression.patch`, summary numbers and open items.

5. **Give the report as the final message.** The report states the pin, the stage's scope and the measurements in numbers. It presents the confirmed candidates with their axis movement and the gates, each reported as unverified. Unproven, unresolved and refuted items appear separately.

Gates carry the "unverified" label because nothing of the target is built or run in this stage. They keep it until the user has run the regression suite.